**How do I mark an async call as finished?**

*I sent `status: "running"` for my slow tool on the Claude Messages API. Do I need some matching "done" status to close the call?*

You don't need one. Async tools (Claude Opus 4.8 and newer models) distinguish two kinds of result. A running result is a `tool_result` block with `status: "running"`, and the call stays open after it. Any other `tool_result` block is a final result and ends the call, so a block without a `status` field does the job.

This running result leaves `toolu_01` open:

```json
{ "type": "tool_result", "tool_use_id": "toolu_01", "content": "Started job 12. The tests are still running.", "status": "running" }
```

Sent later, this final result ends it:

```json
{ "type": "tool_result", "tool_use_id": "toolu_01", "content": "227 passed, 1 failed: test_login" }
```